# Worked example: one student's use of AI Fluency for students

Amara is a second-year student who has been pasting assignment questions into a chatbot. She gets answers but suspects she is not learning much, so she enrolls in AI Fluency for students, a course on Claude Academy.

**Choosing a tool.** The course recommends having an AI chat tool for hands-on practice. Its examples are shown in Claude.ai, and Amara normally uses a different chatbot. She can keep it, since any chatbot will work.

**Naming the problem.** One skill the course teaches is distinguishing between using AI to do your work and using AI to genuinely learn. Amara recognizes her habit as the first kind. The alternative she is taught is to treat AI as a thinking partner, one that supports her learning and career development without standing in for her critical thinking or creativity.

**Setting up supports.** She learns to configure two things: an AI learning partner and a living learning journal. Both are meant to enhance her learning rather than replace it.

**Staying in charge.** The course stresses being "the human in the loop", which means keeping agency, judgment and responsibility while working thoughtfully with AI systems. It also teaches learners to create a personal AI collaboration policy, so Amara writes one of her own.

She finishes with a learning partner, a learning journal and a personal policy, and she remains the person responsible for judging the work she does with AI.